Code reviews that caught real issues and gave real explanations, at a quality engineers recognized as genuinely useful, were what one payments CTO credited to Claude after a mid-2025 comparison with another AI coding tool. He judged Claude Code's written code and its reviews together as "considered best across the board." The assessment, quoted in Anthropic's case study, came from Fabio Rapposelli of Satispay.